**Omit resource parameter and Microsoft's MCP servers**

**Omit resource parameter** can stay unset for certain Microsoft servers in Claude Desktop 20.24353.0 or later: `api.fabric.microsoft.com`, `mcp.management.azure.com`, and `mcp.dev.azure.com` with the organization's path. Claude Desktop leaves out the OAuth `resource` parameter for them by itself, provided that the managed MCP server entry meets the setting's requirements for **Client ID**, **Scope**, and tenant, issuer or endpoint URLs. Unset is not the same as **Off**. With **Off** (`false`), Claude Desktop sends the parameter and Microsoft Entra ID refuses the sign-in.